**`CLAUDE_CODE_DISABLE_BACKGROUND_TASKS`**

`CLAUDE_CODE_DISABLE_BACKGROUND_TASKS`, set to `1` under `env` in Claude Code's managed settings, stops all background work. Claude Desktop v19.39161.1 (2026-12-17) named it alongside a change on third-party (3P) deployments that affected Code tab commands whose results a hook or plugin reads. Such a command could move to the background after a minute, and `PostToolUse` hooks then missed its output. When this was the first managed setting, administrators also set `parentSettingsBehavior` to `"merge"` to keep Desktop's policy. On Windows, if people use WSL sessions, they also set `disableWslSessions` to `false` in machine policy.